Event payloads and the `delivery.secret` carried in a subscribe request are the two things that would travel in cleartext if MCP webhook delivery ran without TLS. The Events Extension (SEP-3415, created 2026-10-05, Final) also observes that no legitimate remote-server deployment lacks TLS in 2026. It therefore states the rule at the MUST level: a webhook callback, the URL that receives the server's event POSTs, uses `https`.